A property-management agent pays contractors once a repair passes a photo review. The review is slow, so the application replies "review in progress" and delivers the verdict later. The developer assumes that the `pay_contractor` tool won't be touched until then.

That assumption is unsafe with async tools on the Messages API (Claude Opus 4.8 and newer). After a `tool_result` block with `status: "running"`, Claude isn't paused. It keeps working, and it can call a risky tool, such as a payment or a deploy, before an approval or a check has passed.

The precondition belongs in the application's code. The handler for `pay_contractor` looks up the review in the application's own records and refuses to pay unless it has passed. Don't rely on Claude's reading of a tool result, whether the running result or the later verdict, to hold the payment back.